`cma-server-upstream` is the Secret, in the namespace `cma-server`, that gives the self-hosted Claude Managed Agents server on Kubernetes its Claude API key for model calls. The key is stored under `ANTHROPIC_API_KEY`. You can use another inference provider instead of the Claude API. During the install, the value comes from `UPSTREAM_KEY` in `secrets.env`, a file set to `chmod 600` that you delete once the Secrets exist.

```bash
source secrets.env
kubectl -n cma-server create secret generic cma-server-upstream --from-env-file=/dev/stdin <<EOF
ANTHROPIC_API_KEY=$UPSTREAM_KEY
EOF
```